Faster migrations and less manual code review overhead are two outcomes on which Anthropic says it offers actionable guidance to viewers of a Claude Code webinar. That guidance comes alongside what Anthropic calls proven best practices from major banks. Both appear in "Claude Code in Financial Services: From Analyzing Data to Modernizing Legacy Systems," which can be watched on demand.